**Admin tooling and helper scripts in anthropics/financial-services**

Administrators working with the Microsoft 365 add-in have their own tooling in the anthropics/financial-services repository, kept apart from the financial-services plugins in a folder named `claude-for-msft-365-install/`. Contributors looking for the repository's helper programs have a different place to go. The shell script `deploy-managed-agent.sh` and the Python files `check.py`, `validate.py`, `orchestrate.py` and `sync-agent-skills.py` are all found in the `scripts/` directory.